Kenji maintains a TypeScript web app and a Python worker, and both need to parse what comes back when Claude adds an item to its todo list. He has been guessing at field names. In the Claude Agent SDK, the `TaskCreate` tool adds the item, and its structured output arrives in `tool_use_result` on the user message that holds the `tool_result` block. The shape is:

```
{ task: { id, subject, description? } }
```

The nested `task` object has the assigned `id`, the `subject` title and an optional `description`. For TypeScript the shape is documented as `TaskCreateOutput`. In Python the field is a plain dict with the same layout, so Kenji reads `id` from the dict under `task`. Both sessions need the Task tools, which Claude Code v2.1.268 and later provides by default only on Claude Opus 4.7, Claude Sonnet 4.6, Claude Haiku 4.5 and earlier models. Other models need an opt-in.